During a pull request review at a music licensing company, a developer notices that a colleague wrote CPU as a limit and memory as a request. The change is meant to prepare their Kubernetes deployment of self-hosted Claude Managed Agents for jobs in which one agent starts many others to check track credits.

The colleague has the two reversed. When sizing a server for dynamic workflows, the beta feature that lets an agent write a script to start many agents and combine their results, CPU is set as a request and memory as a limit. Both keys sit under `server.resources` in the server values file:

- `requests.cpu`: 4 vCPUs per server
- `limits.memory`: 8 GiB per server, plus 1 GiB if the Files API is used

Those amounts apply when runs often approach 128 workflow agents at once, the per-server maximum with the default `scheduler.max_concurrent_turns`.